When two enabled OpenTelemetry export targets in the same organization both cover a workspace, the Claude API sends that workspace's spans to both of them, because spans go to each enabled target whose coverage includes the workspace. Each target records an OTLP/HTTP endpoint, the headers attached to all deliveries, the content of the exported spans, and its workspace coverage. The Claude API calls this organization-owned resource a telemetry destination, and returns it as a `TelemetryDestination` object.